# Design note: threat model for IP allowlist automation

**Scope.** An automated job manages our organization's IP allowlist through the Claude Admin API (beta, header `admin-ip-allowlist-2026-10-22`). The job holds a write credential, meaning one that can replace the list.

**What a stolen write credential can do.** It can widen the list until every IPv4 address is admitted. It can also shrink the list so that every covered system except its own is blocked, and in a Claude Console organization that includes production API traffic. In Claude Enterprise, an Enterprise Admin API key with `write:ip_allowlist` doesn't stop working when its creator changes role or leaves.

**The disabled state is also exposed.** With the allowlist off, a thief can edit the list from any address. Those edits take effect when someone turns the allowlist on. A review of the full list is therefore a required step before enabling it.

**Fewer stored secrets.** In a Claude Console organization, a job whose platform has an identity provider can use a short-lived token through WIF in place of a stored key. Remaining keys go in a secrets manager and are deleted once unused. That cleanup covers Console Admin API keys created before we adopted this API. In Claude Enterprise, tools that only read the list get `read:ip_allowlist`.

**Detection.** Once the Compliance API is set up, its Activity Feed records each range that a request adds or removes. A Claude Console organization without it has no record of who changed the list. The monitor has a blind spot: a write can block the very system that reads the feed. We therefore raise an alert whenever the feed reader receives a 403, in addition to alerting on the changes it sees.